Marcus is a freelance web developer whose client, a tutoring business, wants live lessons to play inside its own site and also wants a page showing the account's users. He writes one request: "embed meeting in our site and list users with the rest api". He wonders which half should drive the build.

The router described for the `zoom-general` skill in the partner-built Zoom plugin (anthropics/knowledge-work-plugins) keeps the SDK skill primary. When a query mixes SDK and REST intent, it emits the warning "mixed SDK + REST intent; keep SDK as primary and use REST only for resource workflows". The check in the example router is:

```ts
if (s.restApi && (s.meetingEmbed || s.customVideo)) {
  warnings.push('mixed SDK + REST intent; keep SDK as primary and use REST only for resource workflows');
}
```

Here `s` holds the keyword signals detected in the query. For Marcus, the embedded lesson is SDK work, and REST serves only the user list.